Argument order is easy to get backwards when Python code clears a plugin's installation setting: the plugin comes first in the URL path, yet the target comes first in the call. The example below removes the organization-wide setting of an organization-owned plugin in a Claude Enterprise organization, using an Enterprise Admin API key with `write:plugins`. A group's `rbac_group_` ID would go in the same position.

```python
client = anthropic.Anthropic()

client.organization.plugins.installation_settings.remove(
    "organization",
    plugin_id="plugin_01Hq3vX8kZcN2mB7pR4tY9wL",
)
```

The Python SDK's Plugins API method here is `installation_settings.remove`.